**`web_fetch` in self-hosted Claude Managed Agents 0.20.0**

`web_fetch`, the agent tool that fetches URLs, differs in two ways in self-hosted Claude Managed Agents 0.20.0 compared with 0.18.0. First, it fetches only URLs that come from certain sources and refuses the rest. When a URL comes from somewhere else, such as a system prompt, send it in a user message. Second, every `web_fetch` call makes an extra model request. Your inference provider bills that request, so each fetch costs more than it did before the upgrade.